**Checking whether an organization's IP allowlist is enforced**

Whether an organization's IP allowlist is being enforced can be read through the Claude API beta, and the same call returns the allowlist itself. One `GET` request therefore covers both the contents of the list and its enforcement state:

```
GET /v1/organizations/ip_allowlist
```

In the beta reference this operation goes by the name Get IP Allowlist.